A chess coaching site uses Claude with a position-lookup tool in a nightly summary job, a review screen, a debugging console and a live commentary panel. Its Go developer wonders whether each needs its own loop. The Anthropic Go SDK's beta tool runner, which manages the tool use loop, can be consumed in several ways.

The nightly job wants only the final response, so `RunToCompletion()` suits it as the one-shot option. The review screen processes every message in the conversation, which is what the `All()` iterator provides. In the console, `NextMessage()` moves forward one step per call. Those three work on a runner from `client.Beta.Messages.NewToolRunner`. Live commentary calls for the streaming variant, which has its own constructor and reader: build it with `NewToolRunnerStreaming()` and read it with `AllStreaming()`.